A help desk lead at a county records office has just configured a test machine and wants a quick visual way to tell whether staff will be sent to the agency's own login instead of a personal account.

The sign-in screen of the Claude Code command-line tool answers this. On a device correctly set up for Claude for Government (Claude Code is in early access there and needs version 2.1.336 or later), he starts `claude` in a terminal as an ordinary user who has not signed in. If that user has used Claude Code on the device before, he runs `/login` at the Claude Code prompt to bring up sign-in.

Exactly one option should appear: the **Cloud gateway** screen, showing the agency's gateway address. That address is the value of `forceLoginGatewayUrl` in the device's managed settings, in the form `https://<claude-for-government-host>/gateway-api`.